**I've always fed Claude one step at a time: search this, now read that file, now combine them. Do I still need to?**

Not in the new Claude experience, which merges chat with Claude Cowork. Describe the outcome you want and Claude works through the steps itself, including searching the web, reading your files, running code and putting the results together. For example: "Go through these five interview notes and pull out the top themes, with a quote for each." You don't select a mode first, a quick question still gets a quick answer, and several tasks can run at the same time. The experience is rolling out in stages on Pro, Max and Ultra, and is available on Team and Enterprise where Chat and Cowork unified is turned on.